**Required headers for the Tunnels API**

The Tunnels REST API at `/v1/tunnels`, which manages MCP tunnels on Claude Platform (research preview), requires three headers on every request:

```
Authorization: Bearer <token>
anthropic-version: 2026-10-21
anthropic-beta: mcp-tunnels-2026-06-22
```

The `<token>` value is the access token exchanged through Workload Identity Federation (WIF). These headers apply to Claude Platform; a tunnel in Claude Enterprise has its own credentials.